Mei develops accounting software on a Windows laptop, with Claude Code connected through Foundry. After an update, searches across her large codebase feel quicker, and she is curious what changed and whether she could use her own search binary instead.

Claude Code 2.1.352 improved the speed of Grep and Glob, its search tools, on Windows by reusing one search process. The improvement includes sessions on Bedrock, Vertex and Foundry, so Mei's setup benefits.

Opting out takes two things together. She needs `rg` on her `PATH`, and she needs this environment variable:

```
USE_BUILTIN_RIPGREP=0
```

With both in place, she is opted out of the reused search process. Without any change on her part, the faster behavior applies on Windows from 2.1.352.